An agent that renews domain names through a registrar's website performs several browser steps in one turn. Its developer wants to cache the history up to the end of each turn and is unsure which of the turn's blocks should carry the marker, so he tags two of them to be safe.

One is enough, and any member block works. In a batch action with the Claude API's browser use or computer use toolset, `cache_control` is accepted on any of the turn's member `tool_use` or `tool_result` blocks. Wherever it sits, it takes effect at the end of that batch.

His two markers therefore behave as a single cache breakpoint, yet both count toward the request's limit of four breakpoints. The second one uses up a slot and caches nothing extra. He should set `"cache_control": {"type": "ephemeral"}` on at most one block in any turn.